The record below describes the credential collection of an end user named Alice in Claude Managed Agents (beta), tagged so that it maps back to an internal user ID:

```json
{
  "type": "vault",
  "id": "vlt_01ABC...",
  "display_name": "Alice",
  "metadata": { "external_user_id": "usr_abc123" },
  "created_at": "2026-03-18T10:00:00Z",
  "updated_at": "2026-03-18T10:00:00Z",
  "archived_at": null
}
```

Such a collection is a vault, and this full record is the response to creating one. The `metadata` tag is optional. The Python SDK call that produces it is:

```python
client.beta.vaults.create(
    display_name="Alice",
    metadata={"external_user_id": "usr_abc123"},
)
```